One reviewer praises a contract summary for being brief while a colleague cares more about whether the statute references are right. Often no objective metric exists to settle the matter, although many other natural language processing tasks do have one. Anyone assessing Claude's legal summarization should expect this difficulty: judging summary quality can be a highly subjective process that shifts with what each reader values.